A regional sales manager has a habit: get an analysis from Claude as text, then spend Sunday evening pasting paragraphs into slides and retyping totals into cells.

Claude can hand back the finished files instead. It creates documents, spreadsheets with working formulas, and presentations that open in PowerPoint. The manager can ask, "Turn this analysis into a 10-slide deck I can present on Monday," then download the file and use it anywhere, or ask Claude to keep refining it. To see a trend before building the deck, he can ask for a chart, diagram, or interactive visual, which Claude builds right in the conversation.

In the new Claude experience, which merges chat and Claude Cowork, no mode has to be picked first. It is rolling out on Pro, Max, and Ultra, and is on Team and Enterprise where Chat and Cowork unified is turned on.